**When "done" can be written down in advance**

Some agent work falls short in predictable ways: one topic gets thin coverage, a quote drifts from its original, or a citation points to a press release when a filing was needed. If you could have written that feedback down before the agent started, the job is a candidate for automated grading. Detail-heavy work and work that must cover everything on a list benefit most clearly. The Claude Managed Agents beta feature for this is Outcomes, where your written standard becomes a rubric that a grader agent applies after each writer turn.